A volunteer maintains a library's book recommendation bot and cannot get at the organization's usage and cost reports. The bot calls the Claude API, shows the reply and stores nothing else. Any attempt to reduce spend would be guesswork, since there is no number to compare before and after.

The first change to make is logging `response.usage` from every API call. Adding this logging counts as a free win in its own right, meaning a change with no cost to output quality, and it ships as its own diff like any other cost lever.

Without the usage and cost reports, that log becomes the measurement channel for everything that follows. When the volunteer later enables prompt caching or trims the prompt, the logged `response.usage` values are what show whether cost per task moved against the previous kept configuration.